Crop, zoom and code-execution tools help Claude Sonnet 5.5 with technical drawings only from `high` effort upward. Effort is the main control for how much the model thinks. At `low` or `medium`, these tools don't improve how accurately the model reads a drawing. The benefit begins at `high` and is largest at `xhigh` and `max`. Dense charts behave differently, since the same tools help there at every effort level.